Most people on a data team reach the same internal service address, while two of them test against a staging copy. Their workaround is two nearly identical Claude Code config files, one per address.

One `.mcp.json` file, the project file that defines MCP (Model Context Protocol) servers for Claude Code, can serve both groups, because it accepts two forms of environment variable reference:

- `${VAR}` becomes the value of the environment variable `VAR`.
- `${VAR:-default}` becomes the value of `VAR` when it is set, and `default` when it is unset.

With `"url": "${API_BASE_URL:-https://api.example.com}/mcp"`, the testers set `API_BASE_URL` and everyone else leaves it unset. An empty string counts as set, so it does not trigger the default. In a remote server's `url` and `headers`, certain credential names such as `NPM_TOKEN` read as empty and their fallback is ignored.